**`session_thread_id` on tool confirmations and custom tool results**

`session_thread_id` is an optional field on two Managed Agents session events in the Claude API beta: `user.tool_confirmation`, which allows or denies a pending tool execution, and `user.custom_tool_result`, which supplies a custom tool's result. On both, the server sets the field to the subagent thread that the event was routed to. When the event was routed to the primary thread, the field is omitted.